**`permissions.blockWritesOutsideWorkingDirectories` and settings files**

`permissions.blockWritesOutsideWorkingDirectories` is a Claude Code setting with a direct effect on settings files. While it is on, Claude Code refuses writes to settings files made through the `Write`, `Edit`, and `NotebookEdit` tools. The refusal holds in every permission mode, so it does not matter whether the session runs in `default`, `acceptEdits`, `plan`, `auto`, `dontAsk`, or `bypassPermissions`, the mode that otherwise allows writes to protected paths.